The morning sitrep, routine 5 in Anthropic's oncall-kit, is a read-only weekday summary of at most 6 lines. A zombie is an incident that is open and silent past a threshold, 24h in the template. With nothing to report, Claude is told to post nothing.

```
@Claude every weekday at {{8:30am {{TZ}}}}: read paging-log.md and the
lessons.md entries since the last sitrep, plus the open incident records,
and post at most 6 lines: each open incident (state + one-line story a
fresh reader can land on), yesterday's log-tier observations worth a
human eye, and any zombie (open, silent >{{24h}} — per ONCALL.md's
lifecycle rules, with the three-leg evidence line). If there is genuinely
nothing — no open incidents, no log-tier entries — post nothing at all.
```